Each term, an agent on a university's own server reconciles the course catalog with room schedules. It runs on self-hosted Claude Managed Agents and sends its model calls to Claude through Microsoft Foundry. The developer can't tell whether calls that start on campus hardware are handled differently from the university's other Foundry traffic when it comes to zero retention.

For legacy zero data retention (Legacy ZDR), what matters is the Azure subscription that holds the Foundry resource. When Legacy ZDR is enabled for it, the server's model calls are covered in the same way as other Foundry calls.

The developer therefore finds which subscription holds the resource and asks the Anthropic account team or Microsoft seller about its retention settings. ZDR on a different subscription or on a Claude Console organization doesn't carry over.